**When a vector search returns only numbers**

A search result made up of nothing but arrays of numbers gives a language model nothing useful for generating a response. What the model needs as context is the text that those numbers, the embeddings, correspond to. The remedy in a Retrieval-Augmented Generation (RAG) system is to save each chunk's original text next to its embedding, so that retrieved chunks are usable right away. Claude Academy's "Claude with Amazon Bedrock" course does so in Python through metadata passed to its custom `VectorIndex` class:

```python
store.add_vector(embedding, {"content": chunk})
```